**Worked example: one division question through a calculator tool on the Claude API (Python)**

The Claude Cookbook recipe "Using a calculator tool with Claude", published April 3, 2024, uses the Anthropic Python SDK with the model set to `claude-opus-4-1`. It gives Claude a tool named `calculator`, which has one required string parameter, `expression`. A tool is a function that the developer describes in the `tools` argument of `client.messages.create` so that Claude can ask for it to be run. The recipe's recorded run of one question went through four stages.

1. **The question.** The user message was "What is 15910385 divided by 193053?" The first response came back with stop reason `tool_use`, which means that Claude asked for a tool call and had not yet given the final answer.
2. **The translation.** The question was in plain English, but the tool takes an arithmetic string. Claude replaced the words "divided by" with the `/` operator and supplied the input `{'expression': '15910385 / 193053'}`.
3. **The execution.** Claude did not run the calculation. The developer's Python code did, through this dispatcher:

```python
def process_tool_call(tool_name, tool_input):
    if tool_name == "calculator":
        return calculate(tool_input["expression"])
```

Here `calculate` is the recipe's own function, and it returned the string `82.41459599177428`. It relies on `eval()` purely for demonstration. The recipe labels that bad practice and recommends `ast.literal_eval` or a math parser for production.

4. **The answer.** A second request carried the string back in a `tool_result` block, with `tool_use_id` set to the `id` of Claude's tool request. Claude then replied with one text block: "So 15910385 divided by 193053 equals 82.41459599177428."